How much could accuracy rise if each ticket were paired with past tickets that resemble it? A developer at an event ticketing site wonders this while holding thousands of labeled conversations, only a handful of which appear in the prompt that the Claude API classifier uses.

The technique is retrieval with a vector database: run a similarity search over a dataset of examples and pull out the most relevant ones for the current query. It has been shown to improve classification accuracy from 71 percent to 93 percent. Anthropic's classification recipe lays it out in detail at https://platform.claude.com/cookbook/capabilities-classification-guide.

It suits highly variable requests, where enough examples are hard to fit in one prompt. To learn the gain on its own tickets, the site can run its test cases with and without retrieval and compare both against its accuracy threshold.